**An agent that summarizes before it has said much**

Luca built a travel-research agent with `tool_runner` in the Anthropic Python SDK, gave it a server-side web search tool, and turned on `compaction_control`. The conversation is still short, yet the history keeps getting replaced by a summary.

This matches a limitation of the SDK's automatic context compaction, the feature that summarizes history once token usage passes a threshold. As of the Claude Cookbook guide from November 2025, it did not work optimally with server-side sampling loops, such as server-side web search tools. Cache tokens accumulate across those sampling loops, so compaction can trigger prematurely, based on cached content rather than the actual conversation history.

The guidance at that time was to avoid SDK compaction for server-side sampling workflows and wait for the limitation to be addressed. Luca should leave it off for this agent and keep it for agents that use client-side tools.